The `/architecture` skill in the Engineering plugin, from Anthropic's anthropics/knowledge-work-plugins repository, advises users to include non-functional requirements when asking for an Architecture Decision Record (ADR) or a design evaluation. It names four of them and weighs them equally with features: "Latency, cost, team expertise, and maintenance burden matter as much as features." This is the third of the skill's three tips.